"How do I actually give it the job from my shell?" asks a developer of a wine shop's tasting-notes tool. Her Claude Managed Agents session exists, its ID is in `$SID`, and she has been hand-writing JSON for `curl`.

A task reaches a session as a `user.message` event, and the `ant` CLI sends one with a single flag value:

```sh
ant beta:sessions:events send --session-id "$SID" \
  --event '{type: user.message, content: [{type: text, text: "Summarize X"}]}'
```

She replaces `Summarize X` with her own instruction. The `beta:` prefix sets the right `anthropic-beta` header.

Order matters if she also wants to watch the work live. `ant beta:sessions:events stream` only delivers events emitted after the stream opens, so she opens it before sending. Because `ant` prints nothing when the stream connects, an event sent too soon can still be missed, and a short pause such as `sleep 1` gives the stream a moment to connect.